WebDAV is a security risk when Claude Code runs on Windows. Anthropic recommends against enabling it and against allowing Claude Code to access paths such as `\\*` that may contain WebDAV subdirectories. With WebDAV enabled, Claude Code may be able to trigger network requests to remote hosts, bypassing the permission system. Microsoft has deprecated WebDAV due to security risks.